New hires at a regional credit union can't get past the sign-in screen of their email assistant; it stops with an error. The help desk lead, Dana, is about to start renaming models on the company's LLM gateway, the service that routes the add-in's requests to a provider.

One check comes earlier. The gateway uses `gateway_api_format: anthropic`, and when `GET /v1/models` fails on such a gateway, sign-in to the Claude add-in stops with an error. An IT team troubleshooting Claude for Outlook should therefore fix that endpoint first.

Dana has the gateway team call `GET /v1/models` with a user's token and repair it if it fails. After that, they confirm that the response lists an ID that Outlook accepts, such as `claude-opus-4-7` for Claude Opus 4.7. Outlook needs Claude Opus 4.7 or later, or Claude Sonnet 5 or later.